Halfway through practicing for a Torts class, a student named Dana states the holding backwards. Part of her hopes to be told the correct version so she can move on.

In Anthropic's claude-for-legal repository, the Law Student plugin's `cold-call-prep` skill instructs Claude otherwise. For a wrong answer, Claude does not give the answer. It asks a narrowing question, a smaller question that points toward the right one, such as "What facts does the court rely on?" and walks the student to it. If Dana is stuck, Claude is to narrow further. The skill's example for that moment is: "Before we go to the holding — what's the procedural posture?" This matches the plugin's stated approach of "Learning mode, not answer mode."